Teachers, coaches, and district teams working in K-12 education have a dedicated set of learning material on Claude Academy. The material comes in three forms, namely courses, guides, and classroom workflows, and its purpose is to back up the craft that great teaching depends on. A district team member or a classroom teacher looking for these resources will find them grouped in the collection named Claude for K-12.